While reviewing a config file for an e-commerce marketplace's vulnerability triage bot, a new hire finds the string `claude-mythos-5` in the Claude API settings and `anthropic.claude-mythos-5` in the Amazon Bedrock settings. She also hears colleagues talk about aliases and snapshots, and she wants to understand how the names relate to model versions before she edits anything.

Both strings are model IDs, the identifiers for Claude Mythos 5 on each platform. The model is available only to organizations verified through Anthropic's verification programs. For the naming system in general, Claude Platform has a page titled "Model IDs and versioning", which explains how model IDs, aliases, and pinned snapshots work:

```
https://platform.claude.com/docs/en/about-claude/models/model-ids-and-versions
```

That page covers the terms her colleagues use, so it is the one to read before she changes the config.